**Steerability try-it lesson in Claude Academy's "AI Capabilities and Limitations": where does it fall, and how much time?**

Its title is "Try It Out: Steerability", it is lesson 11 of 13, and it takes 5 minutes. Within the Claude Academy course "AI Capabilities and Limitations", the lesson before it is "Steerability", and those two together make up the Steerability section. The lesson after it is "When Properties Collide". When you finish those 5 minutes on lesson 11, two of the 13 lessons are still ahead of you.